A ferry operator's crew-rostering agent began as one process that stays up all day. The team now also wants short-lived processes that each serve a single job and then quit. Both designs use `EnvironmentWorker`, the SDK helper that serves self-hosted environments in the Claude Managed Agents beta, through different methods.

The all-day process calls `run()` (`Run()` in Go), which continues indefinitely and picks up sessions as they arrive. The short-lived process calls `handle_item()` in Python, `handleItem()` in TypeScript, or `HandleItem()` in Go. That method serves one work item and returns when the worker finishes with the item's session. It does not claim anything itself: a poller must already have claimed the item, and that poller can be `ant beta:worker poll --on-work` or the team's own code.